**`--from` vs `--from-trusted`?**

The choice depends on which key signed your archived checkpoint, the signed snapshot of the Access Transparency transparency log (beta) that you saved earlier. Normally you give `axt-verify` the archive with `--from`, and it makes the log prove it still extends that checkpoint. If the signing key has since rotated out, pass the file with `--from-trusted` instead. A `--from` file whose signature doesn't verify under the ECDSA key built into your release fails with exit status `1`.

A planned rotation doesn't invalidate old archives. Earlier keys remain listed in the verifier key set, so archived checkpoints keep verifying against it. With either flag, a file whose origin isn't your organization's fails.